Say a long coding session on the Messages API should get at most five consultations with the advisor model in total. The beta advisor tool offers no setting for that, so the application tallies the executor model's advisor calls itself. Before acting on the fifth, it confirms that no advisor call is still awaiting its result. If thinking blocks are in the history, it sets `thinking.block_binding.prefix_mismatch_behavior` to `"drop_block"`, since the request can otherwise get a 400 error. Old `advisor_tool_result` blocks and the `advisor-tool-2026-03-01` header stay. The step that enforces the limit is dropping the advisor tool from `tools`.